An account executive at a logistics company drafts his proposals and follow-up emails with Claude. His deal materials live in Valuecase, and he wonders whether he can work on them from the same chat where he writes.

Valuecase MCP, offered as the Valuecase App on the Claude marketplace, makes that link. It connects Claude to a user's Valuecase workspace. Once connected, the user can create, manage, and monitor digital sales rooms and onboarding spaces directly from the conversation. For the account executive, this means setting up a room for a new prospect, changing an existing one, or checking on it, all inside his exchange with Claude. The same connection covers onboarding spaces, so it still applies after a prospect signs and becomes a client. He adds it with the "Add to Claude" button on the listing.